Authentication issues with Claude's Microsoft 365 connector on a work or school account have several standard checks:

- Confirm that "Work or school account" was chosen. Such an account can't sign in through "Personal account."
- Confirm that the Microsoft 365 license is active.
- Check with the admin that tenant-wide consent has been granted.
- Ask the admin whether organizational policies require IT to approve third-party app access.
- Try a different browser, or disable ad blockers and privacy extensions that might block authentication popups.
- Clear cookies and cache, then try again.